**Worked example: following one meeting through Circleback**

Consider a product team holding a customer call on Zoom, with Circleback, the Claude-based meeting intelligence platform, capturing it. The steps below trace the capabilities that Anthropic's case study attributes to the product.

1. **Capture.** Zoom is one of the supported settings. Circleback works across all major meeting platforms, including Google Meet and Slack huddles, and it also handles in-person meetings recorded through mobile apps, so the same flow would apply if the team had met around a table.

2. **Processing.** Circleback's meeting processing pipelines convert the conversation into clear outcomes the team can act on. When the case study was written, the platform ran on Claude Haiku 3.5 and Claude Sonnet 4, integrated throughout.

3. **Automation.** Suppose the customer asks for a new feature during the call. Circleback's custom automations can identify feature requests, create tasks in Linear, update CRMs (customer relationship management systems), and route product feedback to the right teams. The Circleback team said Claude's instruction following gave them the precision such automated workflows need, and its founders named large context windows and consistent performance as reasons Claude suited the core product.

4. **Retrieval.** Weeks later, someone needs to recall exactly what the customer asked for. Agentic search, Circleback's search capability, lets teams locate specific information anywhere in their entire meeting history rather than in a single set of notes.